**Where do the Claude Enterprise spend limit calls live in each SDK? I looked for a top-level `spend_limits` on the client.**

The Spend Limits API sits under the beta organization namespace, spelled according to each language's conventions:

| Language | Path |
| --- | --- |
| Python | `client.beta.organization.spend_limits` |
| TypeScript | `client.beta.organization.spendLimits` |
| C#, Go | `client.Beta.Organization.SpendLimits` |
| Java | `client.beta().organization().spendLimits()` |
| PHP | `$client->beta->organization->spendLimits` |
| Rust | `client.beta().organization().spend_limits()` |

From the command line, the `ant` CLI groups the same endpoints under `ant beta:organization:spend-limits`. Whichever you use, authenticate with an Enterprise Admin API key from a Claude Enterprise organization. The SDKs and the CLI supply the `anthropic-version` header themselves.